Firewall info, HA status, active sessions and system resources each have a tool named after them in a plugin for Palo Alto Networks PA-Series firewalls and Panorama. The tool names are `get_firewall_info`, `get_ha_status`, `get_active_sessions` and `get_system_resources`. All four appear in the Claude marketplace listing on claude.com for PanOS MCP.